**Claude Code v2.1.318 and blank `~/.claude.json` files**

Claude Code v2.1.318 marks a change in how a blank configuration file is reported. In earlier versions, a blank `~/.claude.json` with no backup was reported as corrupted. From v2.1.318, Claude Code instead prints a startup message saying the file `was empty and no backup holds anything`, and it starts with defaults for what the file holds, namely account details, MCP servers, and per-project state.